On Monday morning, an analyst named Hollis goes to collect the output of a large weekend job and cannot find it. The team shares scripts, and one of them is a cleanup routine, so Hollis wants to know whether the job was removed and by whom.

The Claude Compliance API activity feed answers this. The `platform_message_batch_deleted` activity type records that a Message Batch was deleted via `DELETE /v1/messages/batches/{message_batch_id}`. The deletion covers the batch together with its results.

```
GET /v1/compliance/activities?activity_types[]=platform_message_batch_deleted
```

Each record has a `message_batch_id` field holding the ID of the deleted batch, in a form like `"msgbatch_01HX..."`. Hollis compares it with the ID saved in the job log. On a match, `actor` identifies who or what deleted the batch, and the optional `created_at` field dates the record.